While adapting an agent to Claude Fable 5.2, a team might delete a few lines from its agents' notes and rules, trim or extend the system prompt, and reword a tool description. Those updates should go to freshly started conversations and stay out of stored ones. Resuming a stored conversation after changing `system`, `tools`, or an earlier message can fail the prefix check, and Claude Fable 5.2 requests that fail the prefix check receive a 400 error.